**What can go in `initial_events` when creating a Claude Managed Agents session, and is there a cap on how many?**

`initial_events` is an optional array of events that Claude Managed Agents (beta) sends to the session at creation time. It holds at most 50 events, and they are processed in the order you list them.

Just two event types are supported: `user.message` and `user.define_outcome`. Any other type is not accepted in this field. Since the array is optional, you can also leave it out and send events after the session exists. In the Java and PHP SDKs the field is spelled `initialEvents`, and in C# and Go it is `InitialEvents`.